# Design Note: Trimming the Built-in Toolset for a GitHub-Focused Agent

**Context.** Our Go service creates an agent in Claude Managed Agents (beta) whose work centers on a GitHub MCP (Model Context Protocol) server. We want to keep the built-in agent toolset, but this agent has no use for web fetch or web search.

**Decision 1: disable the two web tools individually.** `anthropic.BetaManagedAgentsAgentToolset20260401Params` accepts a `Configs` slice in which each element targets one tool. We add an `OfWebFetch` element and an `OfWebSearch` element, each with `Enabled` set to false.

**Decision 2: use the auto permission policy as the toolset default.** That setting sits in `DefaultConfig.PermissionPolicy`, where the `OfAuto` variant is given an empty policy struct.

```go
toolset := &anthropic.BetaManagedAgentsAgentToolset20260401Params{
    DefaultConfig: anthropic.BetaManagedAgentsAgentToolsetDefaultConfigParams{
        PermissionPolicy: anthropic.BetaManagedAgentsAgentToolsetDefaultConfigParamsPermissionPolicyUnion{
            OfAuto: &anthropic.BetaManagedAgentsAutoPolicyParam{},
        },
    },
    Configs: []anthropic.BetaManagedAgentsAgentToolConfigParamsUnion{
        {OfWebFetch: &anthropic.BetaManagedAgentsWebFetchToolConfigParams{Enabled: anthropic.Bool(false)}},
        {OfWebSearch: &anthropic.BetaManagedAgentsWebSearchToolConfigParams{Enabled: anthropic.Bool(false)}},
    },
}
```

**Decision 3: list this toolset beside the MCP toolset.** The value above becomes the `OfAgentToolset20260401` entry in the agent's `Tools`, next to an `OfMCPToolset` entry for the GitHub server. The platform allows both in the same list.

**Decision 4: keep GitHub credentials out of the agent.** An MCP server declaration in the agent's `MCPServers` field is not the place for authentication. The credentials go in a vault, which is the credential store that a session attaches when it is created.